**Q: I've been writing long, careful paragraphs in our CLAUDE.md because I figured more explanation gives Claude more to work with. That's the right instinct, isn't it?**

The claude-md-improver skill, from the CLAUDE.md Management plugin in Anthropic's claude-plugins-official repository, advises the opposite. Its tip on length reads: "CLAUDE.md should be human-readable; dense is better than verbose". A CLAUDE.md file supplies project context to Claude Code, and the skill wants that context concise. Conciseness is also one of the six criteria in the skill's quality report, worth 15 of 100 points, where the check is that the file has no verbose explanations or obvious information. When the skill proposes updates, it avoids a long explanation if a one-liner suffices.